**One script's command waits behind another's**

A shell command from one script can sit until a command from another script in the same thread finishes. A later command can also overtake an earlier one that is pending your confirmation, since the pending one has no hold on the shell. Both effects come from the single shell that a thread's scripts share for `bash` calls in a cloud environment. A self-hosted sandbox differs: the worker picks the shell for each call, and multiple `bash` calls may be open at once. These rules cover async tools in Claude Managed Agents (beta).